While sketching the architecture of a museum audio-guide app, a developer labels the arrow from Microsoft Foundry to Anthropic "anonymous". Her reasoning is that the museum reaches Claude through Microsoft, so Anthropic presumably can't tell which Azure account a request came from.

The label is wrong. Microsoft passes identifiers for the customer's Azure account to Anthropic on each call to Claude through Microsoft Foundry. They include three items:

- the tenant
- the subscription
- the Foundry resource that the call went to

This happens under both hosting options, Hosted on Azure and Hosted on Anthropic, so choosing one over the other doesn't change it. She relabels the arrow to show that Anthropic receives the tenant, subscription and Foundry resource identifiers with every call.